**Capacity planning for the Claude Message Batches API: four numbers and a sample calculation**

An online store wants new descriptions for 250,000 catalog items, and nobody needs them before the next seasonal release. The Message Batches API on Claude Platform fits this kind of job. A batch is a group of Messages API requests submitted together to `POST /v1/messages/batches` and processed asynchronously, meaning that the answers are collected later instead of coming back in the same call. Four numbers shape the plan.

*Price: 50%.* Batched requests cost half of standard prices. The store gives up immediate answers and pays half as much for the same work.

*Size: 100,000 requests or 256 MB.* These are the ceilings for one batch. By count alone, 250,000 items need at least three batches. If each request carries a long specification sheet, the 256 MB ceiling may be reached before the request ceiling, and the work has to be split into more, smaller batches.

*Time: usually under 1 hour, at most 24.* Most batches finish within an hour, but the maximum processing time is 24 hours. A schedule with a firm deadline should allow a full day between submission and the step that consumes the output.

*Retention: 29 days.* Results stay available for 29 days, and that period is counted from the batch's creation, not from its completion. A batch that takes the whole 24 hours therefore leaves about 28 days for retrieval.

For the store, the resulting plan is three or more batches, submitted at least a day ahead of the publishing step, with the descriptions copied into the catalog database well inside the 29-day window.